**Migration guide: replacing `EnvironmentWorker.run()` with a webhook trigger in TypeScript**

Suppose a TypeScript service runs `new EnvironmentWorker({...}).run()`, the always-on loop that polls the work queue of a Claude Managed Agents self-hosted environment and executes tools locally. Webhook-driven wake is the alternative: the service processes the queue when a session run starts.

**Step 1.** Register a webhook for `session.status_run_started`.

**Step 2.** Replace the endless loop with a drain function that empties the queue and passes each claimed work item to `handleItem()`. Here `client` is the `Anthropic` client built with `authToken: environmentKey`.

```typescript
async function drain() {
  for await (const work of client.beta.environments.work.poller({
    environmentId,
    environmentKey,
    blockMs: null,
    reclaimOlderThanMs: 2000,
    drain: true,
    autoStop: false
  })) {
    await client.beta.environments.work.worker({ workdir: "/workspace" }).handleItem({
      workId: work.id,
      environmentId,
      sessionId: work.data.id,
      environmentKey,
      workSecret: work.secret
    });
  }
}
```

**Step 3.** In the HTTP route, verify the delivery with `client.beta.webhooks.unwrap(body, {headers})` and check that the event type is `session.status_run_started`.

**Step 4.** Call `drain()` as a detached promise, with no `await`, and acknowledge the delivery. A session run takes longer than the webhook delivery timeout allows, so the response must not wait on it.

**Step 5.** Keep the process alive after the response is sent, until the drain completes.

One line deserves attention during the move. The always-on loop did its own claiming and dispatching, and now your code hands each item over, including the item's secret. `workSecret: work.secret` lets the worker mount the session's memory stores. Pass it on every call, because a session that has memory stores attached fails at claim time without it.